**`BetaCodeExecutionToolResultErrorCode` (Claude beta Messages API)**

`BetaCodeExecutionToolResultErrorCode` is the type in the Claude beta Messages API that defines the error codes for a code execution tool result. It is a string limited to four possible values, which are `"invalid_tool_input"`, `"unavailable"`, `"too_many_requests"` and `"execution_time_exceeded"`. No other value belongs to the type.

```
BetaCodeExecutionToolResultErrorCode =
  "invalid_tool_input" or "unavailable" or "too_many_requests" or "execution_time_exceeded"
```